**Why a refund can go out before its approval arrives**

A refund can leave the account while the question "may I issue this refund?" is still unanswered. This happens when an agent keeps working during a pending call and no other mechanism blocks the payment. In Claude Managed Agents (beta, header `managed-agents-2026-04-01`), the feature behind this behavior is async tools, under which the agent makes its tool calls from scripts. A developer who uses async tools therefore has to protect a risky step deliberately, since a call that is waiting on a person leaves the agent free to continue.